**`--load-workers` in the MCP Inspector CLI**

`--load-workers <n>` distributes a single load run across `n` generator processes. It exists because one Node process can only produce so much traffic, and at high load the MCP Inspector may become the limiting factor in place of the server being tested. This command keeps 400 calls in flight at 4000 calls per second for 60 seconds, using four processes:

```bash
mcp-inspector --cli https://example.com/mcp --method tools/call --tool-name search \
  --tool-arg query=mcp --load --load-concurrency 400 --load-rate 4000 \
  --load-duration 60 --load-workers 4
```